Anthropic's Model Safety Bug Bounty Program provides its participants with a free model alias to support their red-teaming, the work of probing the model for jailbreaks. The alias reflects the model and the classifiers that are live on Anthropic's latest, most advanced model. One restriction applies: participants must limit their use of the free alias to authorized red-teaming activities.